Months ago someone renamed a saved credential profile on the server of a PHP job board and forgot the environment variable pointing at it. Nothing broke until the team upgraded the Anthropic PHP SDK. Now the résumé-summary feature fails on the line that builds its Claude API client:

```php
$client = new Client();
```

Earlier versions of the SDK skipped an `ANTHROPIC_PROFILE` value that named a missing or invalid profile, so the stale name stayed hidden. In v1, the release for API version `2026-10-21`, `new Client()` throws `Anthropic\Core\Exceptions\AnthropicException` in that case.

The team can correct `ANTHROPIC_PROFILE` so that it names a valid profile, or unset it so the client moves on to the workload identity federation variables and then the active profile on disk. Passing one of `apiKey`, `authToken`, or `credentials` also avoids the error, because no profile is read then.